The housekeeping agent at a hotel group was narrowed this morning from editing room status to viewing it. A session opened at breakfast can still make edits, and the developer suspects that the change was never saved.

Token reuse explains the symptom. With workload authorization grants, a beta feature of self-hosted Claude Managed Agents, the server signs a short-lived JWT that identifies the agent and trades it at an authorization server for an OAuth access token. The servers then reuse that session's token until it nears expiry, for an hour at most. Until then, the session can miss changes made at the authorization server. Revoking does not close the gap, because an issued token can work until it expires even when revoked.

To make new calls under the grant fail, the developer removes the MCP server's entries and toolsets from the agent and its subagents.